**Q: If I pick the sample files in the prior-auth-review-skill, demo mode turns off all the connector calls, yes?**

No, only one lookup is skipped. The sample files for the `prior-auth-review-skill` in anthropics/healthcare contain a demo NPI, the provider's identifier, of `1234567890` and a sample member ID of `1EG4-TE5-MK72`. That combination triggers demo mode, which skips the NPI MCP lookup, the provider verification step, for that one sample provider only. The other MCP connector calls execute normally, so ICD-10 diagnosis code validation and the CMS Coverage policy search both still run against the sample case.